At 14:02 an engineer saves a new workspace for a parking app's help assistant, and at 14:20 the first new file shows up in her bucket. A colleague argues that plenty of time has passed since the save and proposes switching customers over immediately.

The clock starts at the file's arrival. After Enterprise Frontier Safeguards (EFS, in beta) is turned on for a workspace on Claude Models on Google Cloud (Anthropic managed), send nothing but test requests until 10 minutes after the first new object arrives under `safeguards-data/slab/` in your organization's folder of the bucket. Here that means 14:30 at the earliest. Real traffic stays on the existing workspaces until then, since Sealed Safety Data might go to Anthropic-managed storage before the bucket selection takes effect.

This timing check doesn't work when another workspace already sends data to the same bucket. That case goes to the Anthropic account team first.